Halfway through sending a large survey recording to Google Drive from a field station, a marine biologist loses her connection. She would rather not start over. A resumable upload in the Google Drive API v3 lets her continue, and the google-drive-api skill in Anthropic's claude-tag-plugins repository lays it out in three steps.

First, she sends `POST ?uploadType=resumable` to `https://www.googleapis.com/upload/drive/v3/files` with the metadata JSON and the headers `X-Upload-Content-Type` and `X-Upload-Content-Length`. The response's `Location` header is the session URI, the address that receives the content.

Second, she sends the content by `PUT` to that URI, either in one go or in chunks that are multiples of 256 KiB, each with a `Content-Range` header.

Third, after an interruption, a `PUT` with the following header queries progress so that the upload can resume:

```
Content-Range: bytes */<total>
```